Many jobs need an agent's toolset but have no use for the web. In Claude Managed Agents, a TypeScript call to `client.beta.agents.create` expresses this with one `tools` item. Its defaults are `default_config: { enabled: true, permission_policy: { type: "auto" } }`, and its exceptions are `configs: [{ name: "web_fetch", enabled: false }, { name: "web_search", enabled: false }]`. Because the policy is `auto`, tool calls may wait on approval, and an unwatched run should be answered `deny`. The item's `type` is `"agent_toolset_20260401"`.